**Q: I just installed the litigation-legal plugin from anthropics/claude-for-legal. I assume the outside counsel status emails will now run every week by themselves?**

They won't. Automated scheduling for the oc-status skill requires a scheduled-tasks integration, and that integration is not bundled with the plugin. For a weekly run, set yourself a recurring reminder to invoke the command:

```
/litigation-legal:oc-status
```

The skill is meant for three kinds of request: outside counsel (OC) status requests, weekly outside counsel check-ins, and per-matter status emails drafted from the portfolio log, the `_log.yaml` file that tracks your matters. Without a scheduled-tasks integration, a run happens when you invoke that command.